**Q: What jobs does Claude actually do on Eve Legal's platform?**

Claude runs the heaviest workflows on Eve Legal, an AI-native platform for plaintiff-side law firms. Anthropic's case study on the company lists three of them: analyzing a firm's operations and lawyer performance, dissecting case files that stretch to 70,000 pages, and drafting demand letters in each firm's house style. There is a nightly job as well. Claude monitors thousands of cases across a firm each night and deploys agents based on what it finds. At the time of the case study, Claude Opus 4.8 was Eve's production default for its most complex work.